**`anthropic-version: 2026-10-21` from SDK and CLI clients**

`anthropic-version: 2026-10-21` is what the new major Anthropic SDK and `ant` CLI versions send, in place of the `2023-06-01` that earlier versions put on every request. Their Amazon Bedrock and Google Cloud clients send it too. The removed parameters and old field names are absent from SDK types and from CLI flags and output. On Amazon Bedrock, `2026-10-21` is available only for Claude 4.7 and later models, so calls to models numbered 4.6 or lower should stay on the current SDK version.